`CLAUDE_CODE_DISABLE_BACKGROUND_TASKS` set to `1` strips the `run_in_background` parameter from Claude Code's Bash, PowerShell, and subagent tools. The environment variable also switches off the Ctrl+B shortcut and background runs of forked skills. In addition, Claude Code stops automatically moving subagents, long MCP tool calls, and timed-out shell commands to the background. Two things keep running in the background regardless: MCP tasks and the Monitor tool. Background sessions have a separate switch, so to turn those off as well, set `CLAUDE_CODE_DISABLE_AGENT_VIEW` to `1`.